Authorization in MCP Events, a Beta Model Context Protocol extension, is applied at every step. When a subscription is requested, the server verifies that the principal, meaning the party subscribing, may subscribe with the given arguments. It checks permission again at delivery time, and it terminates the subscription if access has been revoked. An event grants the agent no authority to act. Any tool calls the agent makes in response pass through normal MCP authorization.